A ferry operator's booking assistant has prioritized capacity under a commitment for the summer season, and a separate timetable tool reaches Claude through Google Cloud at an address tied to one region. Both use Claude Sonnet 4.6. The infrastructure engineer asks what a move to Claude Sonnet 5.6 means for deployment, apart from request code.

Two steps apply, and they hold for Claude Sonnet 4.6, Claude Sonnet 4.5, Claude Sonnet 4 and Claude Haiku 4.5 as starting models. An organization with a Priority Tier commitment, like the ferry operator, plans its Claude Sonnet 5.6 capacity without Priority Tier. Code that calls the model through Claude Models on Google Cloud (Google managed), like the timetable tool, replaces its regional endpoints. Each step is conditional: the first matters only where a commitment exists, and the second only on that Google Cloud route.